A credit analyst has a subtle question about a lending contract and needs a thorough written explanation, and her document platform asks her which AI model should do the analysis. On Hebbia, Claude is offered as a model choice, and Hebbia has described when its users pick it. In Anthropic's Hebbia case study, Product Manager Divya Mehta said: "Users choose Claude for analysis over technical documents, credit agreements, or legal documents, especially when asking nuanced questions requiring detailed and descriptive answers." The analyst's task matches two parts of that description, because the document is a credit agreement and the question is a nuanced one calling for a detailed answer. Mehta's statement reports what Hebbia's users choose, and it does not name a particular Claude model version.